# Questions administrators ask about Claude for M365 data

**We turned off third-party analytics in our Claude settings. Is all telemetry off?**
No. For users signed in with a Claude account, the add-in still makes feature-flag requests, sends feature variants directly to Anthropic, and puts identifiers on model requests. Traces, logs and metrics still reach Anthropic, apart from crash log records. A small set of usage events can also stay on, and those contain no conversation content, file contents or file names.

**Why might Sentry still receive records?**
The setting does not stop session records sent to Sentry before the add-in has loaded your organization's settings. Such a record counts sessions and crashes, is sent with the browser's user agent string, and can include the user's account ID.

**We run a third-party platform deployment. Which switch do we use?**
The add-in has none for usage events or error reports, and that holds for deployments managed from the Enterprise Admin Console too. Blocking the Sentry host from the network allowlist is possible, but crash reports sent to Anthropic are unaffected by the block.

**Windows users say their history vanished. What happened?**
Office can open the add-in on a fresh, empty storage folder after the Microsoft 365 updates of September and October 2026 (Version 2608 and 2609), or after a later one. Chats and uploaded skills go unlisted, Instructions and Outlook's Writing style are blank, and sign-in or first-run screens can return. Anthropic is working on it with Microsoft.

**Should the help desk clear the Office add-in cache?**
No. The update deleted nothing, and the data is still in the folder Office used before, but clearing the cache does delete it. Neither the add-in nor support can bring the data back in, so the route is for your IT team to restore the earlier store.